The "Dependencies" question is asked for each agent in the Guided (interactive task creation) mode of the multi-agent-swarm plugin's launch command, shown in the command-development skill of Anthropic's plugin-dev plugin. It sets `multiSelect: true`, which lets the user select several options. Its choices are built from earlier answers, since they list the agents already defined:

```markdown
Question: "What does [agent-name] depend on?"
Header: "Dependencies"
multiSelect: true
Options:
  - [List of previously defined agents]
  - No dependencies
```